The Engineering plugin for Claude can be run in two ways, according to its marketplace listing: together with the tools a user already has, or by itself. The listing's exact wording is "Works with your existing tools or standalone." This line follows the description of the plugin's scope, which covers standups, code review, architecture decisions, incident response, and technical documentation.